**Any way to see from a terminal where our AWS account stands in the Bedrock zero data retention program? I don't want to keep refreshing a web page.**

Query the program with the AWS CLI:

```bash
aws bedrock get-trusted-access-program \
  --program-identifier anthropic-zdr-platform \
  --region us-east-1
```

The value you're waiting for is `eligible`. Until the status says that, don't opt the account in to zero data retention (ZDR) for your end customers on Amazon Bedrock. Anthropic has to approve the AWS account first, and that can take a few minutes once the terms are accepted. Should the wait stretch past an hour, contact your Anthropic account team. Even with `eligible` showing, hold the opt-in until all ineligible traffic has been moved out of the account.